A lever's ceiling in Claude API cost optimization, the most that one cost change could save, is built from two things: the workload's spend components, measured or estimated, and the measured expectations quantified on Anthropic's Cost Optimization page. Any per-model figure in the calculation has to come from a fetched copy of that page. If the fetch failed, the ceiling is carried as a relative bucket such as "largest / medium / small".